**Finding which MCP server and tool a Cowork permission decision concerned**

Because Cowork generally logs MCP tools as `mcp_tool` in `tool_name`, identifying the specific server and tool takes two other values, `mcp_server_name` and `mcp_tool_name`. These can be missing if content capture, which controls the content that exported events carry in addition to metadata, leaves out `toolDetails`, since the whole attribute holding them can then be absent. That attribute is `tool_parameters`, a JSON string of tool-specific parameters on the `tool_decision` event in Cowork's OpenTelemetry export for Team and Enterprise plans.